**Open questions are listed before the practice profile is saved**

Three kinds of unresolved item get shown to the user before setup writes anything final: skipped questions, placeholder answers, and answers that produced a contradiction. To find them, Claude is directed to review all of the answers it has captured. The user then chooses between filling the items immediately and leaving them as placeholders, and Claude waits for that choice before writing the practice profile. This check is part of the cold-start-interview skill in the litigation-legal plugin, published in the GitHub repository anthropics/claude-for-legal.